**I've got three sample input/output pairs for my prompt and nobody around to review them. Options?**

Use Claude as the reviewer. It can help with a few-shot set (the examples included in a prompt) in two ways: evaluating your examples for relevance and diversity, and generating additional ones based on your initial set. Both work with current Claude models, including Claude 4.6 and later and Claude Haiku 4.5. One request can do both:

```text
<examples>
{{MY_THREE_EXAMPLES}}
</examples>

These examples are for a prompt that turns meeting notes into action items. Evaluate them for relevance and diversity, then write two more based on this set.
```

Two additions would bring you to five, which is within the 3–5 range that gives the best results.